Eight scored checks, run per market, assess one app's presence on the App Store or Google Play without writing anything. Four of those checks cover listing fill, top terms in the text, terms close to page one, and keyword gaps against search rivals. This read-only ASO (app store optimization) audit is the job of `aso-audit`, a skill in the AppFollow AI Toolkit plugin for Claude.